**Fields of `usage.iterations` entries**

All four entry types in the `usage.iterations` list of Claude's beta Messages API share five usage fields: `cache_creation` (nullable), `cache_creation_input_tokens`, `cache_read_input_tokens`, `input_tokens` and `output_tokens`. They differ on `model`. A `message` entry has a `model` that can be null. An `advisor_message` entry, which reports usage for an advisor sub-inference iteration, has a `model`, and so does a `fallback_message` entry. A `compaction` entry has no `model` field.